Latency had been the obstacle to code edits, by the account of a Sourcegraph software engineer who said that no model had previously offered the latency the task required. He expected that to change soon for users of the AI coding assistant Cody, saying they would have "the ability to reliably generate code changes, especially with the Claude 3 Haiku model," and he noted that features for this use case were being prototyped. The engineer, quoted in Anthropic's Sourcegraph case study, was Philipp Spiess.